An administrator for a travel booking chatbot has a Google Cloud Storage bucket that passed its setup test. She prefers clicking through settings to writing scripts, and she wants the chatbot's workspace to start using the bucket.

The Claude Console handles this for Enterprise Frontier Safeguards (EFS), which is in beta. Its customer-owned storage keeps a workspace's Sealed Safety Data in a bucket in your own cloud account. The steps are:

1. Open the workspace's **Data retention** page at `https://platform.claude.com/data-controls/retention`.
2. Select the **Enterprise Frontier Safeguards** card.
3. Select the bucket under **Sealed Safety Data storage**.
4. Save the workspace.

Anthropic may refuse the bucket at the save. In that case she shouldn't connect a replacement right away. She contacts the Anthropic account team before connecting another bucket.